Committing to both a problem and a solution at once can pair a technique with an application that it suits poorly. Anthropic's bio-research plugin illustrates this in its Parameter Fixation Strategy skill with a project that locks in GLP-1 delivery and T cell engineering together. Releasing either one repairs it: keeping the delivery goal while leaving the cell type open, or keeping the T cell while leaving its payload open. The skill labels this GLP-1 T cell project over-constrained.